Agentic loops often go many steps without a human typing anything, yet they still have a legal slot for new operator instructions. After Claude emits a `tool_use` block, the application returns the output in a `user` message of `tool_result` blocks, and the Claude Messages API treats that message as a user turn for placement purposes. The instruction goes directly behind it, ahead of Claude's next turn, as a mid-conversation system message (`role: "system"` in `messages`, on supported models like Claude Opus 5.6). Splitting the call from its result with a content-carrying system entry fails with status 400.